One application might route requests to both Claude Sonnet 5.6 and Claude Fable 5.1 while sharing a single set of formatting rules. If lists are desired from Claude Sonnet 5.6, delete any rule that bans them, because that model sticks very closely to formatting instructions. Claude Fable 5.1 uses little formatting to begin with, so it needs either no such rules or a shorter one. The lesson concerns the strict anti-Markdown prompt, which has to be adjusted model by model.